General App (OAuth) is the app type to select when creating a Zoom Team Chat or chatbot app. The Zoom plugin's Environment Setup guide, in Anthropic's knowledge-work-plugins repository, says to open the Zoom App Marketplace at marketplace.zoom.us, click Develop → Build App, and choose it. The guide marks a critical warning against picking Server-to-Server OAuth instead: apps of that type do not support the Team Chat/Chatbot features, and only General App (OAuth) supports chatbots and Team Chat integrations.